Adding up daily distinct counts can count the same item twice, so the Claude API's Get Connector Usage endpoint does not sum them across a date range where that risk exists. A field's value for the range is recomputed exactly, approximated (typical error below 2%), left null, or, for creation-event counts whose daily values cannot overlap, summed per day with an exact result; the field's description states the case. Addable counters are simply summed. This is rollup mode, which Claude Enterprise organizations enable by sending `starting_date` to `GET /v1/organizations/analytics/connectors` with a `read:analytics` key.